A deputy general counsel finishes answering setup questions and stares at the prompt. Her preferences are saved, but she has no idea what to try first or what the tool handles.

The cold-start-interview skill in the corporate-legal plugin, from Anthropic's claude-for-legal repository, anticipates this moment. After writing the practice profile (the config file holding her answers), the skill tells Claude to offer: "Want to see what I can help with?" If she says yes, the skill calls for a specific list, not a generic template, covering diligence issue extraction, the material contracts schedule, written consents, the entity compliance tracker, closing checklist status and post-closing integration, each with a command to try.

One offer solves two problems: not knowing what to do first, and not knowing what the plugin can do. The step is skipped if she already named a concrete first task during the interview.